Claude Managed Agents vaults (per-user stores of third-party credentials) have the following availability and data retention terms.

- Claude API: beta.
- Claude Platform on AWS: beta.
- Claude Models on Google Cloud (Anthropic managed): beta.
- Zero data retention (ZDR): not eligible, with one exception for self-hosted Managed Agents under Legacy ZDR.

Sessions are stateful resources, which means that a transcript is kept until you delete it.